**Choosing a prefix for a file path in a Claude Code permission rule**

Decide first what the path should be measured from, then pick the prefix. Files under the current directory need no prefix, or `./`, as in `Read(*.env)`. A location tied to the settings source that holds the rule takes one slash, as in `Edit(/src/**/*.ts)`. For something in the home directory, start with `~/`, as in `Read(~/Documents/*.pdf)`. A fixed location from the filesystem root takes two slashes, as in `Read(//Users/alice/secrets/**)`. These are the four pattern types that Claude Code's `Read` and `Edit` rules support, all in gitignore syntax.